Drafting documentation, querying case information and translating families' form responses are the three jobs that Claude handles for social workers in one child welfare platform. Each job corresponds to a named core feature: Binti Form and Case Note Completion for drafts, Chat with Binti AI for case queries, and Binti Translate for translation. All three belong to Binti, as described in Anthropic's customer case study on the company.